A new maintainer inherits a Claude agent on Amazon Bedrock and wants to know who made it, when it last changed and whether it is still active. The read-only attributes of the `anthropic_beta_bedrock_agent` resource in the Anthropic Terraform provider answer these questions.

The `version` attribute starts at 1 and increments when an update changes the agent, and `updated_at` is when that version was written. By contrast, `created_at` (when version 1 was created) and `created_by` (the creating caller, null when none was recorded) are the same on every version. The `archived_at` attribute is null if the agent is not archived.

She should not mistake `resource_arn` for an IAM role's ARN. It is the ARN of the agent itself, it never changes, and it is null for an agent created without one.